An open-source maintainer accepts pull requests from people she has never met. Their entries supply addresses, commit hashes and folder paths that end up in shell commands, and she asks what stops crafted text from changing those commands.

The `validate-plugins` GitHub action in `anthropics/claude-plugins-community` adds defenses on top of its invariant checks, the numbered policy rules that it applies to the marketplace. All contributor-controlled values (`url`, `repo`, `sha`, `path`) are re-validated with `assert_safe_*` helpers immediately before shell use. Every interpolation is double-quoted, and `--` end-of-options markers are used on all git invocations.

One part is hers to configure. The workflow that consumes the action should set read access to contents:

```yaml
    permissions:
      contents: read
```